`quote-build`, a skill in the claude-for-manufacturing plugin, draws hours from a ladder, a ranked series of bases called rungs. The consolidated dataset contract says how the ladder changes when a tab is missing. Without the `routings` tab, `quote-build` starts at closed-job actuals, or below, and names the tab as missing instead of concluding that there are no operations. Without the `operation_actuals` tab, the ladder has no rung 2, and that tab is likewise named as missing. Both cases degrade rather than block.